A nonprofit's volunteer-scheduling agents run on self-hosted Claude Managed Agents. The developer configured alert emails for three people, and he doesn't want to wait for a real incident to learn whether the mail relay takes messages.

The server binary has a subcommand for this, `check-mail`. It sends a test email and says whether the SMTP server accepted it. The `-config` flag points to the settings file and `-to` names the address:

```bash
cma-server check-mail -config /etc/cma-server/config.yaml -to user@example.com
```

He runs it inside the server's container, through `docker compose exec` or `kubectl exec` with the binary's full path. A test goes to each recipient, so he runs it three times, replacing `user@example.com` each time. A failure sends him to the server's settings errors. Once the tests pass, he can turn on risk detection, which sends the real alerts.